**One set of approval rules for many repositories**

Teams that want identical pull request rules everywhere in their GitHub organization can keep them in one place. Create a repository called `claude-config`, put the rules in its `.claude/approvals.yml`, and merge that file into the default branch. A repository without the Claude GitHub App is left out, because the rules reach only repositories where the App is installed. Claude Approvals calls this shared file an organization policy.